**Who can connect a second Slack workspace to Claude Tag**

Suppose a company finished Claude Tag setup with one Slack workspace and now wants `@Claude` in another. The person who links the new workspace to the Claude organization needs standing on both sides. In Slack, they must be a Workspace Admin (or Grid Org Admin) of the workspace being connected. In the Claude organization, they must hold the Owner role. Having only one of the two roles does not meet the requirement for adding a pairing.